**Q: Checking my reading of the renewal-tracker colours in claude-for-legal: a deadline exactly 14 days out shows as orange, not red. Right?**

Right. The renewal-tracker skill in the commercial-legal plugin of Anthropic's claude-for-legal repository defaults to Mode 2, a report of contract cancellation deadlines in the next 90 days. It groups them into three urgency bands: red (🔴) for 0–13 days, orange (🟠) for 14–44 days and yellow (🟡) for 45–89 days. The bands are defined as half-open intervals so that each deadline lands in exactly one of them. Days 14, 45 and 90 are boundaries, and none is counted in two bands. Day 14 is therefore orange, day 45 is yellow, and day 90 falls outside the default window.